Eval queries are realistic user prompts, each labeled with whether it should or shouldn't trigger a particular Agent Skill. A skill author builds a set of them to test triggering, meaning whether an agent loads the skill for the right tasks and leaves it alone for the others. The recommended size is about 20 queries, split into 8-10 that should trigger the skill and 8-10 that shouldn't.